**Launch checklist before requesting Claude Managed Agents grant access**

Use this list to confirm that an MCP server and its OAuth authorization server are ready for workload authorization grants, the short-lived JWTs that Anthropic exchanges for access tokens on behalf of agents.

**Feature status**
- The team knows this is a Claude API beta under the header `managed-agents-2026-04-01`.
- The team knows it isn't eligible for zero data retention (ZDR), apart from self-hosted Managed Agents under Legacy ZDR. Sessions are stateful, so transcripts remain until you delete them.

**MCP server**
- It implements MCP authorization.
- Its transport is streamable HTTP.
- Its URL is public, uses `https`, and sits on the default port.

**Authorization server**
- It accepts RFC 7523 JWT bearer token requests with no client authentication.
- It exposes the JWT's header and claims for inspection.

**Metadata**, through which Anthropic discovers the token endpoint as MCP authorization defines
- `grant_types_supported` includes `urn:ietf:params:oauth:grant-type:jwt-bearer`.
- Optionally, `authorization_grant_profiles_supported` includes `urn:ietf:params:oauth:grant-profile:wag`, which advertises support.
- If the protected resource metadata names several authorization servers, the one prepared for grants comes first, because Anthropic picks the first entry.

**Per-customer setup**
- You can tell each customer which scopes to request.
- Where customers can hold several accounts, each account has an identifier, such as `acme-prod`, for the customer to set as `aud_tenant`.
- Customers have a way to decide what their agents may do, either with one policy covering all agents or with access narrowed by workspace or agent ID.